**Q: I opened with "match this bill and sync to QBO", and I then said yes to the confirmation. With the TRES matching skill, my understanding is that I'll still be asked about the sync separately. Correct?**

Correct. In the `tres-invoice-bill-matching` skill of the TRES Finance plugin for Claude Code, a yes to "Apply these changes to {orgName}?" approves only the match between the transaction and the invoice or bill. Fiat alignment, which sets the transaction's fiat value to the invoice or bill amount, needs its own explicit yes. Syncing to the ERP, here QuickBooks Online (QBO), needs one too. The skill's reasoning is that an opening request such as "sync to QBO" was issued before you saw the actual match details, so Claude is told to confirm anyway.